When an artifact gets a new version from somewhere else during a local Claude Code session, two behaviors from release 2.1.274, dated September 17, 2026, apply. A publish based on the older version is halted before sending and comes with the newer page to merge. The outside update also does not start a turn; a later result from the Artifact tool is how Claude finds out. The release reported the first as an improvement to artifact publishing and the second as a change to artifact watching in local sessions.